**Too many rigid rules**

After adopting Claude Code, an architect named Jonas drafted thirty strict rules about function length, naming and comments, and planned to enforce every one mechanically. In a trial run, a length rule forced an awkward split of a parser that read better as one piece.

Most of the time in Claude Code, it is best to let Claude decide. Almost every guideline has exceptions, and with the actual code in front of it, Claude is usually better placed to judge whether a guideline fits than a rule written in advance.

Jonas can state his style guidelines in his prompt or in `CLAUDE.md`, an instruction file that Claude reads and weighs against the code. Configured enforcement, such as a hook or deny rule that Claude Code applies itself, is for the rules he doesn't want left to Claude's judgment.